# Questions and answers: limits and fixed values for typing Claude Messages API data

These questions come up when writing validators or typed models for requests to and responses from `POST /v1/messages`.

**What range should a validator allow for `max_wait_seconds`?**
This optional number on the wait tool (`type: "wait_20261101"`, `name: "wait"`) has a minimum of 1 and a maximum of 86400. It states in seconds how long a single wait may last at most.

**Does a valid value mean the API stops the wait on time?**
No. The model is informed of the limit, but enforcement is left to the developer, whose code has to end the wait.

**How should entries in `container.skills` be typed?**
Each loaded skill has a `type` restricted to `"anthropic"` or `"custom"`, a `skill_id` string, and a `version` string between 1 and 64 characters long. The version is the resolved one, and custom skills report a skill version ID there.

**Can the three document citation types share a base class?**
They can, since `char_location`, `page_location` and `content_block_location` all have `cited_text`, `document_index`, `document_title` and `file_id`, the last two nullable. The subclasses differ in their range fields:

| Citation type | Start field | End field |
|---|---|---|
| `char_location` | `start_char_index` | `end_char_index` |
| `page_location` | `start_page_number` | `end_page_number` |
| `content_block_location` | `start_block_index` | `end_block_index` |

**Which values belong in a web search error enum?**
A `web_search_tool_result_error` object, which can be the `content` of a `web_search_tool_result` block, has an `error_code` with six possible values: `request_too_large`, `query_too_long`, `too_many_requests`, `max_uses_exceeded`, `unavailable` and `invalid_tool_input`.